**`session_thread_id` on a workflow run's tool calls**

`session_thread_id` on a tool-use event in Claude Managed Agents (beta) names the thread that made the call when it comes from a dynamic workflow run. A thread is a context-isolated event stream within the session. The run's calls to a custom tool, its tool confirmations, and its sandbox tool calls on a self-hosted sandbox all appear on the primary thread's stream, which is the session-level stream. The field identifies the caller, but the reply doesn't need it. Answer with the `tool_use_id` or `custom_tool_use_id` alone.